**Schema review: does the Compliance API Security posture check need any storage beyond the activities our SIEM already holds?**

Yes, it needs a separate place for placeholders. The daily check compares two sources: the attestation activities from the Activity Feed, as stored in your security information and event management (SIEM) system, and the Security posture endpoint's current results. The feed can deliver an activity late and does not record every change, while the endpoint keeps no history, so each can show a change that the other does not. A placeholder is the record that stands in for what one of the two sources lacks. Keep placeholders apart from your stored activities.